A procurement tool runs a fixed checklist against each vendor contract, and it currently resends the whole PDF for every question. The Claude Files API fits better: upload the contract once, reuse its `file_id` in each Messages API request through a `document` block, and delete it afterwards.

```python
import anthropic

client = anthropic.Anthropic()

uploaded = client.files.upload(
    file=("contract.pdf", open("contract.pdf", "rb"), "application/pdf"),
)

questions = ["What is the termination clause?", "Summarize the payment schedule."]

for question in questions:
    response = client.messages.create(
        model="claude-opus-5-6",
        max_tokens=16000,
        messages=[{
            "role": "user",
            "content": [
                {"type": "text", "text": question},
                {
                    "type": "document",
                    "source": {"type": "file", "file_id": uploaded.id}
                }
            ]
        }],
    )
    print(next((b.text for b in response.content if b.type == "text"), ""))

client.files.delete(uploaded.id)
```

The saving is in uploads. Upload and delete are free, while file content used in messages is still billed as input tokens. This Python code needs SDK 0.124.0 or later and no beta header, and it targets a feature that Amazon Bedrock and Google Vertex AI lack.